**Text block removal from an earlier user turn**

Text block removal in an earlier user turn returned a 400 error on Claude Opus 5.5 and Claude Fable 5.2 in Anthropic's Messages API test of November 9, 2026. The requests used adaptive thinking and set `prefix_mismatch_behavior`, which relates to prefix checks on thinking blocks, to `"error"`. This edit was reported for the conversation that had no compaction. The sample was small, at one conversation of each kind per model.